The `group_type` filter on the organization and workspace list endpoints of Claude Platform's Rate Limits API has six valid values: `model_group`, `batch`, `token_count`, `files`, `skills`, and `web_search`. Three of them never produce entries. Filtering by `token_count`, `files`, or `skills` yields an empty `data` list, since neither endpoint reports the limits for the Token Counting API, the Files API, or the Skills API. That leaves `model_group`, `batch`, and `web_search` as the values that can return rate limit entries.